**Our infra ticket lists the Cloud KMS project, region, key ring and key as four separate values. Does Claude Platform's Admin API want them as four fields?**

It wants them joined into a single string. When a customer-managed encryption key (CMEK) lives in Google Cloud KMS, `provider_config` has `"type": "gcp"` and a `key_name` set to the full key resource name, which begins with `projects/`. Slot your four values into this pattern in Python:

```python
import anthropic

client = anthropic.Anthropic()

external_key = client.organization.external_keys.create(
    display_name="<friendly-name>",
    geo="us",
    provider_config={
        "type": "gcp",
        "key_name": "projects/<your-project-id>/locations/<region>/keyRings/<your-keyring-name>/cryptoKeys/<your-key-name>",
    },
)
```

Copy the fixed segments exactly, including the capital letters in `keyRings` and `cryptoKeys`. The key must already exist in Google Cloud KMS before you make this call.